**Claude in Microsoft Foundry and the other Anthropic-processed platforms**

Claude in Microsoft Foundry belongs to the group of platforms on which Anthropic acts as data processor. The rest of that group is the Claude API at `api.anthropic.com`, Claude Platform on AWS and Claude Models on Google Cloud (Anthropic managed). Two platforms fall outside it: Amazon Bedrock and Claude Models on Google Cloud (Google managed). On those two, the cloud provider processes the data, and customers look to that provider's data retention and compliance documentation for equivalent controls.